**Warp and the cloud software factory**

Warp is a partner product on the Claude Marketplace, where it appears in the Agentic Infrastructure category with the label "Powered by Claude." The one-line summary on its listing reads: "Warp helps engineering teams build self-improving cloud software factories with open, flexible infrastructure."

In Warp's usage, a software factory is a set of specialized agents that a team orchestrates to automate engineering workflows. The range of work the listing names runs from issue triage and implementation through to code review and verification. The listing describes Warp as an open platform both for building these factories and for running them.

Three choices are left to the team, by Warp's account. First, a factory is defined as code. Second, the team may use any model or any agent harness, a harness being the software that runs a model as a working agent. Third, the factory connects to the tools and environments the team already has. The listing groups these three under the heading "Customize your infrastructure." The "Powered by Claude" label therefore sits alongside a stated openness to other models.

Warp also has a coding agent harness of its own. Beyond the factory platform, the listing names two more ways to reach that harness: Warp's AI-native terminal and Warp's Agent CLI, a command-line interface.